**Calling `reveal_token` more than once**

`POST /v1/tunnels/{tunnel_id}/reveal_token`, the Reveal Tunnel Token endpoint of the Claude API's Tunnels API, can be called repeatedly for one tunnel. Each call returns the same connector token value until the token is rotated. The connector token is used to run the tunnel and is a credential, so every response deserves that care. The Tunnels API is a research preview that requires `anthropic-beta: mcp-tunnels-2026-06-22` and may change without a deprecation period.